**New to this: does Anthropic's PHP library cover Google-managed data controls, and what version should I be on?**

It does, beginning with version 1.14.0 of the Anthropic PHP SDK (anthropic-sdk-php), which was released on 2026-11-24. That version added Google-managed data controls in two places: for Google Cloud projects and for user profiles. Its third feature was support for compliance review cases, notices and items. Install 1.14.0 or anything newer and you have both sets of Google-managed data controls along with the compliance review support. Versions before 1.14.0 include neither.